**I'm reading through how Claude fills flat PDF forms with the pdf skill, and I'm curious about one case. Say the page image clearly shows a field, but the extracted JSON has no trace of it. What is Claude supposed to do then?**

Claude switches to visual analysis for those specific fields. The instruction comes from FORMS.md in the pdf skill of the anthropics/skills repository: when form fields are visible in the PDF page images but absent from form_structure.json (the file that `extract_form_structure.py` writes), Claude follows the Hybrid Approach. Fields that were detected keep their structure-based coordinates, while the missing ones are located from page images with zoom refinement. The visually estimated positions are then converted to PDF coordinates so that fields.json, the file listing what to enter and where, uses a single coordinate system.